The `type` field of a `WorkspaceMember` object in the Claude API gives the object type. A `WorkspaceMember` describes a user's membership in a Workspace and is what the Create Workspace Member endpoint returns. For Workspace Members, `type` is always `"workspace_member"`, which is also the field's default:

```json
"type": "workspace_member"
```

The value stays the same whichever role the member holds.